A support engineer named Tomás is working through an internal ticket. The ticket mentions one role in the team's Claude API organization and gives only its identifier. Tomás wants to look at that single role without reading through every other role the organization has.

Get RBAC Role, one of the Claude API's organization endpoints, does this job: it retrieves one RBAC Role by its ID. The request uses the `GET` method, and the ID goes at the end of the path:

```
GET /v1/organizations/rbac_roles/{rbac_role_id}
```

The braces mark a placeholder. Tomás replaces `{rbac_role_id}` with the identifier copied from the ticket and sends the request. Because the ID in the path names the role to be retrieved, the operation suits a case like his, where the identifier is already known and only one RBAC Role is of interest.